**Sessions that name only an agent ID get the latest version. Surely Terraform references with only an `id` work the same way?**

They don't. With the Anthropic Terraform provider, an `anthropic_beta_deployment` whose `agent` has no `version` stays on its version when the agent gets a new one.

An entry with only an `id` in a `predefined_agents` list (the agents available as subagents or to workflows) also stays put when its agent changes. It takes the latest version at two moments: when you first apply the entry, and whenever its position in the list changes, as when you add or remove an entry above it.

To follow new versions, reference the attribute, as in `version = anthropic_beta_agent.researcher.version`.